Correct UTF-8 conversion with `WideCharToMultiByte` and use of the Canvas API, where the SDK renders the video, via `startVideoCanvasPreview` and `subscribeWithView` were among the strengths noted by the production review in the partner-built Zoom plugin's Video SDK Windows guide. The same list included try/catch blocks on all SDK calls, consistent null checks on SDK pointers, proper interfaces for device enumeration, and all 80+ delegate callbacks in ZoomSDKManager.cpp. The sample credited with these was the Win32 one, ZoomVideoSDK.Win32.